A pair of numbers like `[512, 742]` tells the application the point Claude wants clicked, and a string like `"pictures of cats"` is what Claude wants entered from the keyboard. In the computer use toolset of the Claude API (`computer_toolset_20260801`), the numbers come under the key `coordinate` for `left_click` and the string comes under `text` for `type`. A `screenshot` request passes only `{}`. All of these arguments sit in the `input` field of the `tool_use` block.

```json
{
  "type": "tool_use",
  "id": "toolu_01WkoTUvSHDzTBu2xnGk8Ep8",
  "name": "left_click",
  "toolset_name": "computer",
  "input": { "coordinate": [512, 742] }
}
```